**Brand-new feature: Claude explains error messages to our users in plain language. I know a good explanation when I see one, but there's no answer key. How do I score it?**

A model-graded pointwise rubric fits. You make a second Claude call, the judge, which reads three things: the input, a single output from your app, and a rubric. It returns a score with a short explanation.

This method suits open-ended outputs such as explanations, summaries and drafted emails, where no single answer is correct but the quality criteria are clear. Two situations call for it: you have no baseline system to compare against, which is true of a new feature, or you want an absolute number per case rather than a win rate. Avoid using the exact model under test as the judge.